`ai-governance-legal` is a plugin in Anthropic's claude-for-legal GitHub repository, meant for people who run AI governance. The preamble of its `cold-start-interview` skill names four kinds of work that it covers: use-case triage, impact assessments, vendor AI review and policy monitoring. That preamble also redirects anyone whose work lies elsewhere, with the line "Not your area?" followed by the command `/legal-builder-hub:related-skills-surfacer`.